# Worked Example: Rewriting a Meal Plan Prompt for Claude

This example comes from Anthropic's "Building with the Claude API" course on Claude Academy. It follows a prompt for producing a meal plan through a single revision, in which only the opening line changes.

**Starting point.** The weak version of the prompt asks a question:

```text
What should this person eat?
```

The line names no action for Claude to perform, no deliverable and no limits on the answer.

**Revision.** The question is replaced with a clear and direct instruction, meaning one in simple language that opens with an action verb and states the task:

```text
Generate a one-day meal plan for an athlete that meets their dietary restrictions.
```

**What the new line communicates.** Three pieces of information reach Claude immediately:

| Information | Where it appears in the line |
|---|---|
| The action to take | generate |
| The thing to create | a meal plan |
| The key constraints | one day, for an athlete, meeting dietary restrictions |

**Measured outcome.** The prompt was scored in an evaluation before and after the edit. The original earned 2.32 and the revision earned 3.92. Restructuring the opening line accounted for that gain. These two scores describe this particular meal plan example and are not a predicted improvement for other prompts.

**Why the first line was the target.** The course ranks the first line as the most important part of a whole request to Claude, because everything that follows is framed by it. A well-made first line can therefore change results dramatically, and the move from 2.32 to 3.92 shows the effect in one concrete case.